# Three configuration layers of a Spring AI MCP client in Java

A Java chatbot that reaches Model Context Protocol (MCP) servers through Spring AI is configured in three places. The `brave-chatbot` example, which links Claude to the Brave Search MCP Server over protocol version 2025-11-25, shows each of them.

The first layer is the Maven build. Two starters from the group `org.springframework.ai` are required in `pom.xml`:

```xml
<dependency>
    <groupId>org.springframework.ai</groupId>
    <artifactId>spring-ai-starter-mcp-client</artifactId>
</dependency>
<dependency>
    <groupId>org.springframework.ai</groupId>
    <artifactId>spring-ai-starter-model-anthropic</artifactId>
</dependency>
```

Application properties form the second layer. In `application.yml`, the settings under `spring.ai.mcp.client` describe the client, and `spring.ai.anthropic.api-key` takes its value from `ANTHROPIC_API_KEY`:

```yml
spring:
  ai:
    mcp:
      client:
        enabled: true
        name: brave-search-client
        version: 1.0.0
        type: SYNC
        request-timeout: 20s
        stdio:
          servers-configuration: classpath:/mcp-servers-config.json
        toolcallback:
          enabled: true
    anthropic:
      api-key: ${ANTHROPIC_API_KEY}
```

With these values, `spring-ai-starter-mcp-client` creates one or more `McpClient` objects from the server configuration. The `toolcallback.enabled` setting switches on the tool callback mechanism, which registers every MCP tool as a Spring AI tool automatically. That mechanism is on by default, so the example only states the default explicitly.

The third layer is the server list that `servers-configuration` points to. In `mcp-servers-config.json`, each entry under `mcpServers` gives a command, its arguments and its environment variables:

```json
{
  "mcpServers": {
    "brave-search": {
      "command": "npx",
      "args": ["-y", "@modelcontextprotocol/server-brave-search@0.6.2"],
      "env": {
        "BRAVE_API_KEY": "<PUT YOUR BRAVE API KEY>"
      }
    }
  }
}
```

The Anthropic key and the Brave key both need to be kept secure.